What did you accomplish since the last sync, what are you working on next, and what is blocking you? Having every participant cover those three points is meant to bring blockers to light, keep work coordinated and sustain momentum. The meeting built this way is the stand-up or daily sync, as defined in the stakeholder-update skill of Anthropic's product-management plugin.